# Design note: emitting session-ended events from a self-hosted runner

**Context.** A platform team runs Claude Code cloud sessions in a self-hosted environment (public beta on Team and Enterprise plans) and wants an event whenever a session ends. The runner's `post-session` lifecycle hook sends it.

**Outcome field.** The event copies `CLAUDE_RUNNER_EXIT_REASON`:

* `completed`: the Claude Code process exited normally, or by itself after the session was archived or deleted.
* `failed`: the process crashed, or setup failed after it started.
* `interrupted`: the session was stopped or taken off this runner.
* `abandoned`: reserved for a session claimed by another runner. The hook doesn't currently fire for it, so no such events are expected.

**Mismatch with the runner's counters.** Event totals can differ from the session lifecycle counters. These example causes all reach the hook as `interrupted`:

| Cause | Counted as `completed` by the counters |
| :- | :- |
| Runner released the session to free the slot | Yes |
| Startup timeout | Yes |
| Server moved the session off the runner | Yes |
| Runner's poll noticed an archive or delete before the process exited | Yes |

A draining runner and a session that outlasts `--kill-session-after-min` also produce `interrupted`.

**Authentication.** The hook receives the session access token in `CLAUDE_CODE_SESSION_ACCESS_TOKEN` for session-scoped API calls. Behind a self-hosted Agent Proxy, verifying it, exchanging it, or sending it directly to the Anthropic API requires a runner that registers directly.

**Known gap.** The hook fires only when a session that spawned a child process ends. An abrupt runner termination, such as a VM preemption or power loss, produces no event. Work that must survive such a termination needs periodic snapshots from a Claude Code `PostToolUse` hook inside the session.